A modernization certificate, in Anthropic's article "How to prepare for AI-driven code modernization projects" (September 23, 2026), is the set of conditions every change must meet. Depending on the target, it can include review and analysis conditions. Independent adversarial reviews by Claude, each run in a fresh context window, find no blocking issues. For user interfaces, Claude-driven computer use finds no regressions. Static analysis and security scans show no new findings. For compiled targets, the build is clean and type checks pass.